**`RuntimeError("Not running ...")` in the Managed Agents tool loop (Python)**

This `RuntimeError` is what the Claude Managed Agents reference loop raises when a custom tool call carries a permission that it does not recognize:

```python
if state == "allow":
    return run
raise RuntimeError(f"Not running {call.id}: its permission is {state}")
```

`state` is the call's recorded state, or its `evaluated_permission` if none is recorded, and `run` executes the tool. Known values never reach the raise: `allow` runs with no prompt, `ask` prompts, and `deny` or `"closed"` is skipped. The loop works on the beta sessions API with Python 3.11+ and `anthropic` 2.19.0+, the first version with permission policies on custom tools.